**Our naming convention for S3 buckets uses dots. Will that work for the Enterprise Frontier Safeguards bucket?**

Dots are rejected. The `BucketName` parameter of Anthropic's Enterprise Frontier Safeguards (EFS) CloudFormation template accepts lower-case letters, digits and hyphens only, enforced by this pattern:

```
^[a-z0-9][a-z0-9-]{1,61}[a-z0-9]$
```

The name also has to be the one already on record. If you got the template from the Claude Console, use the bucket name you entered there. If another company registers the bucket for you, use the name you gave that company. The template creates this bucket in your AWS account, so settle on a dot-free name before you enter it or pass it on.